Before a retailer turns on its new support agent, the project manager wants to know who checks it and in what order. With Delight.ai there are two rounds. The first uses a regression testing tool that Delight.ai's engineers built with Claude Code. As software engineer Clara Park explained, the tool takes two inputs, a user persona and a scenario to test, and it automatically generates conversations and runs them at scale. Delight.ai uses it to validate every customer's agent before that agent goes into production. The second round belongs to the customer: its own QA team runs through it and gives Delight.ai the go-ahead to ship. The project manager should therefore set aside time for her own testers after Delight.ai's validation.